Nadia, a platform engineer, sent Claude a batch of lint migrations before lunch. She came back to find five of them reporting "blocked" and three more built on a wrong guess. Her first instinct is to repair each one by hand.

In Claude Code Projects (public beta), Claude runs each task as a thread, a separate session it starts and tracks. When several threads assume something wrong, work around missing access, or stop as "blocked", one gap in the project's setup is usually behind all of them. Before changing anything, Nadia should find out which threads are sound by sending this in the project conversation:

```
For every open thread, list what you asked it to do, what it assumed or couldn't reach, and what it's waiting on.
```

Claude reads every thread and replies in that same conversation.